**Q: MEPAR at Money Forward: what is it, and how did it pick tools?**

MEPAR stands for Money Forward Engineering Productivity AI Research. Money Forward, a Japanese cloud-based financial software company, launched it with the mission of ensuring that every engineer gets a productivity boost. Anthropic's Claude Code case study describes a disciplined evaluation process inside MEPAR. The team ran trials of AI tools with small groups of engineers. Each trial got its own public channel, where members exchanged thoughts and shared how they were using the tools. Only tools that received strong feedback were rolled out. Claude Code went through this evaluation before Money Forward rolled it out across the organization.